Before handing a shared lab machine to a colleague, Kwame clicked the button to sign out of GitHub in Claude Desktop, then noticed that GitHub CLI was still signed in. His company runs Claude Desktop on a third-party (3P) deployment with the bundled GitHub connector.

This is expected. For the built-in Microsoft 365 and GitHub servers in Claude Desktop on 3P, users sign in from the app, and tokens are stored encrypted on the device. There is one exception: when a user signs in to GitHub with GitHub CLI, GitHub CLI keeps the token instead. **Disconnect** in connector settings signs the user out of the connector, but not out of GitHub CLI. Kwame signed in through GitHub CLI, so ending that sign-in is a separate step that he takes in GitHub CLI itself.